Up to 1,000 added accounts and up to 1,000 removed accounts can be listed in a single record of a change to the Claude GitHub App allowlist, the organization's list of GitHub accounts for that App. The accounts, GitHub organizations or users, are given as numeric GitHub IDs. In the Claude Compliance API feed (`GET /v1/compliance/activities`), these lists are optional and belong to the `github_app_link_allowlist_updated` activity: additions in `github_account_ids_added`, removals in `github_account_ids_removed`.